`system`, a parameter of `client.messages.create` in Anthropic's Python SDK, carries the system prompt and can pin the language of Claude's reply. In the request below, the user's question is in English while the system prompt asks Claude Opus 5.6 (`claude-opus-5-6`) for French. The final line prints the response content.

```python
import anthropic

client = anthropic.Anthropic()

message = client.messages.create(
    model="claude-opus-5-6",
    max_tokens=1024,
    system="Always respond in French, regardless of the language the user writes in.",
    messages=[{"role": "user", "content": "How do I reset my password?"}],
)

print(message.content)
```